Self-hosted Claude Managed Agents goes further than hosting sandboxes: you run the whole Managed Agents (beta) service. Agents, sessions, and session history are then stored on your own infrastructure. By default, every model request still sends the conversation history and tool results to Anthropic. Access is not self-serve; request it from your Anthropic account team.